# Three places a Claude project tag shows up, and how far each can be trusted

After a script changes a tag through the Admin API for project tags (beta, header `ce-project-tags-2026-10-09`), three views can be consulted. They may disagree for a while.

**The Admin API.** Get Project Tags, `GET /projects/{claude_project_id}/tags`, reads the tags on one project. The other reads describe tag keys: List Project Tag Keys (`GET /project_tag_keys`), Get Project Tag Key (`GET /project_tag_keys/{project_tag_key_id}`) and List Project Tag Values (`GET /project_tag_keys/{project_tag_key_id}/values`). All four paths extend `https://api.anthropic.com/v1/organizations/apps`. A separate read isn't always needed, since a request that sets or removes tags answers with every tag the project has. That holds even for an Admin API key whose only scope is `write:project_tags`.

**The Compliance API Activity Feed.** The feed gains one activity per request that changes something. Setting or removing tags produces the type `claude_project_tags_updated`, and adding a value to a tag key's list produces `claude_project_tag_key_values_updated`. One gap exists: when a request returns a `503` error but did make its change, the feed might have no activity for it.

**Reports.** A change can take some hours to arrive in reports. In the meantime, usage that happened after the change can be listed under the previous value or under no value. Reports usually correct this within 1 or 2 days.

**Reading a disagreement.** Suppose a project was moved from `team` = `alpha` to `team` = `beta` this morning and the request returned a `503` error. An empty feed doesn't prove that the change failed, and neither does a report that still says `alpha`. Get Project Tags shows which value the project carries.